Replaying captured sessions from an aquarium-shop advisor on Claude Haiku 5.5 produced no dropped reasoning at all. The developer is ready to close the ticket, but a colleague points out that most captured sessions were one question long.

The colleague has a point. Preserved thinking on the Claude API checks `thinking` blocks when they are sent back, against the `system` prompt, `tools` and messages that preceded them. A verdict of "no changes recommended" rests on two conditions holding together: the slice of captured conversations replayed thinking on most turns, and nothing was dropped. One-question sessions satisfy only the second, since they send back little thinking to check. The developer reruns with multi-turn sessions and reports replayed-thinking coverage. If coverage spans most turns and drops remain at zero, "no changes recommended" is a successful outcome and is stated plainly.